**Q: An `anthropic_access` event showed up in today's poll, but its access time is earlier than my previous poll. Did my poller miss it?**

Not necessarily. Access Transparency events, which record Anthropic personnel viewing your covered content, carry two RFC 3339 timestamps with different meanings. `accessed_at` is when the access happened, and `created_at` is when Anthropic recorded the event:

```json
"created_at": "2026-06-08T17:12:09.812446Z",
"accessed_at": "2026-06-08T17:12:06.478035Z"
```

The access time might be earlier than the moment the event becomes visible in your Compliance API Activity Feed. An event usually becomes visible shortly after `created_at`, but visibility can lag, so an event may not have been in the feed yet when you last polled.